**Review notes on a draft summary of Clio**

A student submitted this summary of Clio, the Anthropic system that analyzes usage of its AI products: "Clio always anonymizes everything, so nothing it produces can ever be tied to an account. Staff can't see conversations. Anthropic assumes the outputs are clean." Each sentence needs revision.

**Sentence one drops a condition and an exception.** Automatic anonymization and aggregation are what Clio does when Anthropic uses it for research or to study product usage in aggregate. In those runs it extracts general patterns and trends and omits private or sensitive details. "Always" and "ever" are wrong, because a separate, safety-focused version of Clio exists to improve Anthropic's safety systems, and its results can be linked back to individual accounts. The revision should add that strict access controls restrict those results to a small number of authorized staff.

**Sentence two needs its scope.** The accurate claim is that Clio, in research and aggregate usage analysis, provides Anthropic employees with no access to raw user conversations or customer-specific data. The draft omits customer-specific data and presents the protection as covering every version, although it is stated only for those two purposes.

**Sentence three understates the evidence.** Anthropic did not merely assume the result. It carried out extensive testing, auditing and benchmarking to validate that outputs from research and aggregate runs hold no identifiable private information.

**Suggested rewrite:** "For research and aggregate usage analysis, Clio anonymizes and aggregates information, gives employees no access to raw conversations or customer-specific data, and has been tested, audited and benchmarked for privacy. A different safety-focused version yields account-linkable results that few authorized staff can view."